**Specific program models in tech workforce prompts**

A specific program model in the prompt matters when asking Claude for a tech workforce program toolkit. Describe the actual model, for example 20-week virtual instruction + paid corporate internships + industry certifications, instead of writing "training program." Include employer partnership commitments, the wraparound services provided and realistic outcome targets. This detail produces frameworks grounded in implementation reality rather than abstract concepts.